# Troubleshooting seat shortages on Claude Enterprise plans

**Symptom: "Add member" is unavailable, yet seats appear to be free.**
Look at your pending invitations. An invitation that has not been accepted still counts toward the organization's seat limit. Revoke the invitations that won't be accepted, or purchase additional seats. Members whose tier is "No seat assigned" are not the cause: they stay in the organization without access to Claude, and they are excluded from the seat limit.

**Symptom: a user added through JIT or SCIM provisioning never finishes being set up.**
On plans with the single Enterprise seat, a provisioned user gets a seat automatically only if one is available in your allocation. With every seat taken, provisioning stays incomplete until an owner purchases another seat.

**Symptom: "Chat + Claude Code" does not appear in the Tier dropdown.**
This concerns organizations that have the legacy Chat and Chat + Claude Code seat types. The **Tier** dropdown in **Organization settings > Members** lists only seat types that the plan already owns. If your plan holds no Chat + Claude Code seats, buy one first.

**Symptom: choosing "Chat + Claude Code" brings up a purchase prompt.**
Your legacy plan owns seats of that type, but all of them are assigned, so you are asked to buy one.

**Who can make the purchase:** among the built-in roles, only Owners and Primary Owners can buy seats, through **Organization settings > Organization and access**. A member with a custom role whose Billing permission is set to "Can manage" can also purchase them. Added seats are prorated for the rest of the billing cycle and charged immediately.